Father's Day is approaching, and Omar has a large Etsy shop of leather wallets, belts and key rings. He needs to work out which items suit the occasion and see how their tags, the search words on each listing, would change.

In the Seasonal Planner for Etsy plugin, listed in the Claude marketplace, the `season-tag-plan` skill handles this. It plans seasonal tags for Etsy listings and applies them, with the tags before and after. A plan covers one holiday. The skill is used when a seller asks which listings fit a holiday such as Christmas, Valentine's Day, Mother's Day, Father's Day or Easter. Omar can therefore ask Claude which of his listings fit Father's Day, keeping the request to that single holiday.